**Q: Am I right that documents built with the Motley AI plugin use live data, rather than being a snapshot from the day I made them?**

Yes. With the Motley AI plugin from the Claude marketplace, users can build documents that run on live data and stay up to date. A document can contain text, tables and charts. The plugin works over a business database that the organization has connected, through a semantic layer of shared metric definitions, dimensions and table relationships. Motley's listing also names dashboards, reports and automations as things that users can build from live data.